**Q: Slack formatting is just regular Markdown, isn't it? I've been assuming Claude can write it the same way it writes a README.**

That assumption is mistaken. Slack uses its own markup syntax called mrkdwn, which differs from standard Markdown. The slack-messaging skill, from the partner-built Slack plugin in the anthropics/knowledge-work-plugins repository, tells Claude: "Always use mrkdwn when composing Slack messages". The differences appear in everyday formatting. Bold in mrkdwn is `*text*` rather than `**bold**`, a link is `<url|text>` rather than `[text](url)`, and Markdown headers such as `## headers` are not supported in Slack.